**Is the Code tab in Claude Desktop a cut-down version of the Claude Code CLI? Do I have to pick one?**

No on both counts. The Code tab of the Claude Desktop app runs the same underlying engine as the Claude Code CLI and puts a graphical interface on it. Nothing stops you from running the two at once on the same machine, even on the same project.

Choose by the task in front of you. Desktop is the better fit when you want to manage parallel sessions in one window, arrange panes side by side, or review changes visually. The CLI is the better fit when you need scripting or automation, or when you simply prefer to work in a terminal.